`messages` (`Messages` in C# and Go) must not end with a prefilled assistant turn in a request to Claude Opus 5.6. That pattern, called prefill, can make the Messages API return a 400 error, whichever model the code previously targeted. The Python request below ends on a user turn and meets the rule:

```python
client.messages.create(
    model="claude-opus-5-6",
    max_tokens=4096,
    messages=[{"role": "user", "content": "List three sorting algorithms"}],
)
```